# Decision Guide: Choosing `cacheScope` for an MCP Result

SEP-2549 is a Final Model Context Protocol (MCP) proposal created on 2026-04-09. It records the design as accepted, and the current MCP specification governs if requirements have changed since. The proposal gives results from `tools/list`, `prompts/list`, `resources/list`, `resources/read` and `resources/templates/list` two caching fields. `ttlMs` answers how long a response stays fresh, and `cacheScope` answers who may keep a copy. This guide covers the second choice.

The deciding question is whether a copy fetched for one user may be handed to another user by a shared cache, meaning an intermediary such as a gateway or proxy that sits between clients and the server.

| Answer | Value | Effect |
| - | - | - |
| Yes, any user may receive it | `"public"` | Any client or intermediary, such as a shared gateway or proxy, MAY cache the response and serve it to any user. |
| No, it is for the requester only | `"private"` | Only the requesting user's client MAY cache it. Shared caches, such as multi-tenant gateways, MUST NOT serve a cached copy to a different user. |

These are the only two values. They mirror the HTTP distinction between `Cache-Control: public` and `Cache-Control: private`.

Leaving the field out is also a decision. An absent `cacheScope` defaults to `"public"`, the more permissive setting, under which shared caches may serve the response to anyone. A server author who wants requester-only caching has to state it. The two caching fields of such a result look like this:

```json
{
  "ttlMs": 30000,
  "cacheScope": "private"
}
```

Here the requesting user's client should consider the response fresh for 30 seconds, while a multi-tenant gateway may not reuse it for someone else.